Fatima, an engineering manager, starts Claude Code work from several places. A server's release checklist loads in her JetBrains terminal, but it is missing when she kicks off a task from Slack. She has been pasting the checklist in by hand.

The checklist is an MCP skill, a skill served by a Model Context Protocol server, and support depends on how the session starts. MCP skills work in the VS Code extension, in local sessions started in the Desktop app, and in a terminal, including in JetBrains IDEs. Cloud sessions support them when started at claude.ai/code or in the Desktop or mobile app.

They aren't supported in cloud sessions started with `claude --cloud` or from Slack, in scheduled tasks, in claude.ai project threads, or in self-hosted environments. Fatima can start her cloud session at claude.ai/code instead of Slack.